For two weeks a first-time administrator at a game studio has delayed his Claude Enterprise spend decisions. He has no usage data yet and fears being stuck with a poor choice of model for the whole company.

None of these choices is permanent. The default model, the effort caps (limits on the effort level a role can use) and the cadence of spend reviews are all meant to be adjusted as data comes in. He can begin with a mid-range default model, set effort caps for routine work, put the first review on the calendar, and revise each one after reading the analytics dashboard. One property matters for planning: a change applies from the point at which it is made. If he lowers a default model partway through a month, the effect shows in usage from then on.